**Is my pinned model ID covered by Claude's thinking fixes?**

*We pin exact model strings in config, and a few are older. Which IDs does the Claude API thinking troubleshooting advice apply to?*

Twenty model IDs are supported. Grouped by family:

```text
Fable:  claude-fable-5-2, claude-fable-5-1, claude-fable-5
Mythos: claude-mythos-5-2, claude-mythos-5-1, claude-mythos-5,
        claude-mythos-preview
Opus:   claude-opus-5-6, claude-opus-5-5, claude-opus-5,
        claude-opus-4-8, claude-opus-4-7, claude-opus-4-6,
        claude-opus-4-5-20251101
Sonnet: claude-sonnet-5-6, claude-sonnet-5-5, claude-sonnet-5,
        claude-sonnet-4-6
Haiku:  claude-haiku-5-5, claude-haiku-4-5-20251001
```

Two of them, `claude-opus-4-5-20251101` and `claude-haiku-4-5-20251001`, carry a date suffix, so compare whole strings against your config. Being on the list doesn't make the models behave alike. Claude 5 and later models think by default, while some models keep thinking off until you set `thinking`, and the default for `display` also varies by model.